**Decision guide: will edited history produce a 400 on my model and platform?**

Claude's preserved thinking check compares a replayed `thinking` block with the system prompt, tools and messages before it. If these were edited, the request may fail with a 400 saying the block "is bound to a different conversation." Work through these questions to see how exposed you are.

*Is the model Claude Fable 5.2, Claude Mythos 5.2, Claude Opus 5.6 or Claude Sonnet 5.6?* The check covers every account. The same is true of Claude Mythos 5.1 when it runs on the Claude API, Vertex or Foundry.

*Is it Claude Fable 5.1, Claude Opus 5.5, or Claude Mythos 5.1 on another platform?* The answer turns on `thinking.block_binding.prefix_mismatch_behavior`. A value of `"error"` makes the 400 certain. An unset field makes it possible.

*Are you on Bedrock or Vertex with one of those conditional models and the field unset?* The possible 400 applies to accounts and projects whose first use of Claude there came on or after August 31, 2026. Earlier ones might or might not receive it. An old account is therefore not exempt, and the repair effort is identical whichever side of the date you fall on.

*Are you using the Message Batches API?* The default differs there. With the field unset, failing thinking blocks are dropped, or on some models can be let through, and the item does not fail. Only `prefix_mismatch_behavior: "error"` causes an item to end as `errored` on this check.

*Do you want to set the field explicitly?* That needs the beta `thinking-binding-controls-2026-08-01`, offered on the Claude API, Claude Platform on AWS, Bedrock and Vertex. Whether Foundry has it is unconfirmed.